Shared artifacts in Claude give a team one doc to work on together. An artifact is something Claude creates from a chat, such as a document, and once it is shared, teammates see each other's comments and changes as they happen. This takes the place of downloading a file, sharing it, editing it, and sending it back. Sharing options depend on the user's plan.